The Ambiguous plugin for Claude includes tools for CRM (customer relationship management), mail and collaboration in the tool list on its Claude marketplace page. Ambiguous is a workspace for human-AI collaboration whose 17 apps include CRM, Mail and Chat. Among the eight tools shown here, six begin with `add_` and two begin with `ack_`.

```
add_deal_line_item
add_pipeline_member
add_forwarding_address
add_mail_thread_comment_reaction
add_shared_drive_member
add_team_member
ack_mentions_activity
ack_thread_activity
```